A developer for a language school has her Windows app joining Zoom sessions and showing the instructor. When students arrive, their video windows stay empty, and she needs to display them.

For remote participants in the Zoom Video SDK for Windows, the `video-sdk/windows` skill in the partner-built Zoom plugin (anthropics/knowledge-work-plugins) recommends the Canvas API, in which the SDK renders video directly into a window handle. The work happens in the `onUserJoin` callback, which receives an `IVideoSDKVector<IZoomVideoSDKUser*>` list. The code walks it with `GetCount()` and `GetItem(i)` and subscribes to each user's canvas.

```cpp
void onUserJoin(IZoomVideoSDKUserHelper*, IVideoSDKVector<IZoomVideoSDKUser*>* userList) {
    for (int i = 0; i < userList->GetCount(); i++) {
        IZoomVideoSDKUser* user = userList->GetItem(i);
        IZoomVideoSDKCanvas* canvas = user->GetVideoCanvas();
        canvas->subscribeWithView(userVideoHwnd, aspect, resolution);
    }
}
```

The skill's fuller pattern also compares each user with `getMyself()` in this callback, so that only remote users are subscribed.